# Timeline: working at the Claude Code prompt, 2.1.186 to 2.1.195

These entries trace changes to everyday terminal use of Claude Code, Anthropic's agentic coding tool, from the oldest release to the newest.

**2.1.186.** Bash mode, in which a line starting with `!` runs as a bash command, changed its behavior. Such commands now trigger Claude to respond to their output automatically. Previously the output served as context only. Putting `"respondToBashCommands": false` in settings.json keeps that earlier behavior.

**2.1.187.** Select menus in fullscreen mode gained mouse click support. This covers permission prompts, `/model`, `/config` and other menus.

**2.1.191.** The `/rewind` command gained support for resuming a conversation from before `/clear` was run. The same release cut the cost of displaying output: the Claude Code changelog reports that CPU usage during streaming responses fell by about 37%, achieved by coalescing text updates to 100ms.

**2.1.193.** Bash mode (`!`) gained live file path autocomplete.

**2.1.195.** A new environment variable, `CLAUDE_CODE_DISABLE_MOUSE_CLICKS`, disables mouse click, drag and hover in fullscreen mode. Wheel scroll keeps working when it is in use.

Two features in this list were changed in two stages. Bash mode got automatic responses in 2.1.186 and path completion in 2.1.193. Fullscreen mouse handling got clickable menus in 2.1.187 and a way to switch clicks off in 2.1.195.